Players of a tabletop game ask a rules bot questions all evening, and every request resends the same 100,000-token rulebook to Claude Sonnet 4.6. At the $3 per million tokens (MTok) base input price, that is $0.30 per question, and the developer has started deleting chapters to save money.

Prompt caching fits this case: repeated content is written to a cache and later read back at a lower rate. Claude Sonnet 4.6 has these prices:

- 5-minute cache write: $3.75 / MTok
- 1-hour cache write: $6 / MTok
- Cache read: $0.30 / MTok, which is 10% of this model's base input price

Writing the rulebook costs $0.375 for the 5-minute cache or $0.60 for the 1-hour cache, and each read costs $0.03. The read percentage differs by model, so these figures apply to Claude Sonnet 4.6 specifically.